Creating a marketing or sales presentation means taking knowledge and generating an artifact such as slides or a PDF. That act of synthesis closely resembles the workflow that succeeds in coding, on one view, because every agent is basically a coding agent underneath, and this opens up uses outside coding. The view belongs to Notion product manager Eric Liu, who told Anthropic in a Q&A about Claude Managed Agents that he sees the pattern transitioning into the rest of knowledge work.